**"Scopes not appearing" and "App can't be added" in Zoom setup**

"Scopes not appearing" and "App can't be added" are two issues covered by the Zoom plugin's team-chat environment setup guide. The first points to the wrong app type: a Zoom Team Chat app must be a General App (OAuth), not Server-to-Server OAuth, so the developer should verify which one was created. The second means required configuration is missing, and the fix is to complete all steps in Basic Info and Features.